**Created a plugin over the API and nobody can see it**

*First try with the Claude Enterprise Plugins API: `POST /v1/organizations/plugins` worked, but colleagues can't find the plugin anywhere. What did I miss?*

Check its installation settings, which decide who can use an organization-owned plugin. A plugin created through the Plugins API begins with none of its own and inherits the default of its marketplace, the container that holds it. Unless someone has set that default, it is `not_available`, which hides the plugin from members.

You have two fixes. Give the plugin a setting, for the organization or a group, with `POST /v1/organizations/plugins/{plugin_id}/installation_settings/{target}`. Or set a default on the marketplace, which plugins without their own organization-wide setting inherit. `available`, `auto_install` and `required` all expose the plugin.